# Decision Guide: Retry a Failed Zoom REST API Call, or Change It?

This guide follows the advice in `common-errors.md`, part of the rest-api skill of the partner-built Zoom plugin in Anthropic's knowledge-work-plugins repository.

**Change the request when the status is 400, 404 or 409.**
- With `400 Bad Request`, the usual causes are missing required fields, invalid JSON or validation errors. Check the request body format and the required fields.
- With `404 Not Found`, the resource does not exist. An invalid userId or meetingId is a common cause, as is wrong use of the `me` keyword, which a User OAuth app should use in place of a userId. Verify the resource ID and review the `me` rules.
- With `409 Conflict`, an email already exists or the operation is a duplicate. Use unique identifiers.

**Slow down when the status is 429.** A `429 Too Many Requests` means the rate limit was exceeded through too many requests per second or per day. The recommended response is to throttle requests and implement exponential backoff, in which the wait lengthens with each attempt.

**Refresh, then retry once, when the token has expired.** HTTP 401 combined with Zoom error code `201` in the response body identifies an expired access token. The plugin's sample function `apiCallWithRetry` detects the case and responds with these lines:

```javascript
if (response.status === 401) {
  const error = await response.json();
  if (error.code === 201) {
    const newToken = await refreshAccessToken();
    options.headers['Authorization'] = `Bearer ${newToken}`;
    return await fetch(url, options);
  }
}
```

**Wait and retry when the status is 5XX.** Use exponential backoff for `500 Internal Server Error`, and retry after a delay for `502 Bad Gateway`. On `503 Service Unavailable`, look at status.zoom.us and try again later.